Anthropic's Python example for the Claude Enterprise Spend Limits API builds its client without mentioning a key or a header:

```python
client = anthropic.Anthropic()
```

This works because the example picks up the Enterprise Admin API key from the `ANTHROPIC_API_KEY` environment variable, as the `ant` CLI examples do, and because the SDK and CLI attach the version header automatically. A raw cURL request has no such help. It must name both headers explicitly: `anthropic-version`, plus `x-api-key` with the key as its value.